An attestation on the Security posture page may be removed by a person or may end automatically, and the Activity Feed of Anthropic's Compliance API names the two outcomes differently. An automatic ending comes with a `system_actor` and keeps the ended value in `status`, and its `action` is `lapsed`. Removal by a person comes with a `user_actor` and drops both `status` and `review_date`, and its `action` is `cleared`. Both appear under the type `org_security_control_attestation_updated`.